A research software engineer must estimate cell mixtures for many tissue slides and prefers one reusable call to a notebook of separate steps. The spatial transcriptomics reference in the scvi-tools skill, part of Anthropic's Bio-Research plugin in anthropics/knowledge-work-plugins, provides a complete DestVI pipeline as the function `deconvolve_spatial`. DestVI estimates cell type proportions per spot from a single-cell reference. Here `adata_ref` is that reference with cell type annotations, and `cell_type_key` is the column in `adata_ref.obs` holding the labels, `"cell_type"` by default. The other defaults are 20 latent dimensions, 200 epochs for the reference model and 500 for the spatial model.

```python
def deconvolve_spatial(
    adata_spatial,
    adata_ref,
    cell_type_key="cell_type",
    n_latent=20,
    max_epochs_ref=200,
    max_epochs_spatial=500
):
```